Restoring Anthropic's access to a customer-managed encryption key (CMEK), like re-enabling a disabled key, is the way to reverse a cutoff in Claude. Either action brings back access to the data that the key protects. The recovery has two limits. First, requests that failed while the key was disabled aren't retried. Second, disabling the key doesn't pause retention periods.